The platform team behind a language-tutoring app activated its Amazon S3 bucket and sent a workspace update that names the bucket and turns off review by Anthropic's staff. The request is refused, and resending the same body changes nothing.

This is an Admin API attach for customer-owned storage under Enterprise Frontier Safeguards (EFS, in beta), which stores a workspace's Sealed Safety Data in your own bucket. Read `error.details.error_code`, because two codes point at permission and policy. `approval_required` means the organization doesn't have Anthropic's approval to turn off Anthropic Human Review. `workspace_policy_violation` means the organization's own policy refuses the request, for example because that policy requires Anthropic Human Review.

The first code concerns an approval from Anthropic, and the second concerns a rule inside your organization. With either one, the failed request changes nothing unless the `message` lists changes that were saved.